Version two of a board-game rules explainer beats the original, and the studio's designer wants to know what was altered and why. She clicks its row in the results summary, and the panel that slides open has nothing in it.

That panel is the diff drawer in the full eval viewer of the claude-api skill, opened by clicking a non-baseline row in the Summary table. It is meant to show a diff and a rationale for the variant, the modified version of the app being compared with the baseline. Its content comes from the variant's `change.md` / `change.patch` files, and an empty drawer means they are missing.

Every non-baseline variant needs them. The developer adds the files for version two and rebuilds `report.html` with `build-report.mjs`, then clicks each remaining non-baseline row to confirm that it shows a diff and a rationale too.